**Our Claude app's answers are good enough, and we just want it cheaper or faster. What happens to quality if we hill-climb on that?**

Quality is held in place. A hillclimb changes the app and re-runs a fixed eval round after round, and when its goal is to cut cost per request or cut latency, the headline quality metric is held within noise of the baseline. It does not have to improve, but it must not regress by more than the eval's noise. For a cost goal with accuracy as the headline metric, the entry in `_state.json`, the loop's state file, looks like this:

```json
"goal": {"target": "cost_usd", "direction": "lower", "hold": ["accuracy"]}
```